**What `inline-tools-2026-09-15` adds to MCP requests**

Sent next to an MCP connector header that supports pinned tool lists, `inline-tools-2026-09-15` makes it possible to add a Model Context Protocol (MCP) server partway through a Messages API conversation. The headers that support pinning are `mcp-client-2026-09-15` and `mcp-client-2026-11-21`, and a request carries only one of them. Both betas are named in the `anthropic-beta` HTTP header, separated by a comma:

```
anthropic-beta: mcp-client-2026-11-21,inline-tools-2026-09-15
```